**`metadata` keys in `ant apply` files**

`metadata` behaves differently from other nested fields in Claude Managed Agents files synced by the Anthropic CLI's `ant apply` (2.18.0 or later). Deleting a `metadata` key from a resource's file does remove that key from the resource. This is an exception. For a key such as a toolset's `default_config`, deletion can leave the old value in place, so the full wanted value has to be written out instead.